Model calls, data and images each bring a prerequisite when self-hosted Claude Managed Agents goes onto Kubernetes. The server makes model calls with a Claude API key unless you use another inference provider. The database is PostgreSQL 16 or later, reachable from the cluster. Images come from a registry the cluster can pull from. Whoever installs needs cluster-admin rights or an equivalent, as the install creates namespaces, Roles and a ClusterRoleBinding. That person works from the extracted release archive's top directory, with `openssl`, `docker buildx`, `kubectl`, `helm` and the `ant` CLI installed.